# From First Build to SDK Update: Stages of a Zoom Meeting SDK Linux Bot

This sequence arranges the advice of the Meeting SDK Linux scenarios guide, part of the partner-built Zoom plugin in anthropics/knowledge-work-plugins, by the point in a bot's life at which it applies.

**Writing the code.** The guide's resilient bot checklist says to test with the actual SDK headers instead of documentation examples, to use heap memory mode for raw data, and to detect the SDK version at compile time or runtime.

**Preprocessing.** Compile-time detection defines `USE_OBF_TOKEN` for v5.15.0 and later:

```cpp
#if ZOOM_SDK_VERSION >= 51500  // v5.15.0
    #define USE_OBF_TOKEN
#endif
```

**Building in Docker.** The guide's multi-stage build begins with a builder stage on `ubuntu:22.04`. It installs `build-essential` and `cmake`, along with `libx11-xcb1`, `libxcb-xfixes0`, `libxcb-shape0`, `libglib2.0-dev` and `libcurl4-openssl-dev`. The pattern `zoom-meeting-sdk-linux_*.tar.gz` matches any SDK version, and `cmake -B build && cd build && make` compiles the bot.

**Assembling the runtime image.** A second `ubuntu:22.04` stage copies the bot binary and the SDK's shared libraries out of the builder:

```dockerfile
COPY --from=builder /app/build/meetingBot /usr/local/bin/
COPY --from=builder /tmp/lib*.so /usr/local/lib/
```

**Running.** The checklist says that the bot should always check capabilities before it calls methods.

**Updating the SDK.** The guide prescribes five steps in order. First, read the release notes for breaking changes. Second, check header files for the actual method signatures. Third, test compilation with `-Werror=deprecated`. Fourth, update authentication if new token types were added. Fifth, verify that the raw data flow still works.